**Is there a slash command to make the cash flow forecast run every month?**

No separate command exists for that. In Anthropic's Small Business plugin, which lives in the GitHub repository anthropics/knowledge-work-plugins, the cash-flow-snapshot skill is itself schedulable. The skill's file puts it this way: "Scheduling is a property of this skill. There is no separate command for it." The skill is the one that builds a 30/60/90-day cash flow forecast with confidence bands and named risk flags. Its monthly preset is a cash heads-up before the month turns, so the scheduled run comes ahead of the new month rather than after it has started.